To end all of your app's connections on a customer's user profile without sending a revocation request to `auth.claude.com`, go through the Claude API. The result matches a revocation that carries `user_profile_id`. Put the app's client ID in the `oauth_app_id` field and call the unlink endpoint, `POST /v1/user_profiles/{id}/unlink`. An empty `revoked_connection_ids` in the reply means that nothing was active to end. This route belongs to Linked billing in Claude Platform OAuth, which is in beta.